Error handling for customer-paid Claude API requests has to look in two places. A 400 response from the API is what you get when such a request uses billable code execution features. A per-request result of `errored`, with an `invalid_request_error`, is what you get when the request was part of a message batch. Both are refusals under Linked billing, the beta Claude Platform OAuth feature that charges usage to a customer's own Claude organization, and they differ in where the refusal is reported.